# Tabletop Exercise: The Proxy Host May Be Compromised

Run this drill with the people who operate an MCP tunnel on Claude Platform (research preview). The facilitator reads each prompt and compares answers with the expected response.

**Prompt 1: "Someone may have gained control of the host that runs the proxy. Does the breach procedure apply?"**
Yes. It is triggered by a believed compromise of the tunnel token, the TLS keys or the proxy host.

**Prompt 2: "What do you type first?"**
The command that stops the tunnel stack. A Docker Compose operator uses the breach form, not the plain `docker compose down` of a planned decommissioning:

```bash
docker compose down --timeout 0
```

A Helm operator runs the command that also serves for planned teardown:

```bash
helm uninstall mcp-tunnel -n mcp-tunnel
```

**Prompt 3: "The stack is down. Archive now?"**
Not yet. The upstream MCP servers, meaning the servers behind the tunnel, are detached first. They are removed from any Managed Agent sessions that use them, and their URLs are dropped from the `mcp_servers` block of Messages API requests.

**Prompt 4: "List what remains, in order."**
Archive the tunnel, contact Anthropic support, rotate downstream credentials, and review logs before restoring service. Together with stopping and detaching, that makes six steps.

**Prompt 5: "The replacement tunnel is provisioned. May it go online?"**
Only after the proxy, cloudflared and MCP server logs for the suspected compromise window have been inspected.

**Debrief question:** do alerts already fire on warnings, errors and unusual traffic patterns from the tunnel stack? That monitoring is recommended for everyday operation.